A department's course coordinator likes the idea of turning whiteboard notes into a textbook-style chapter, but she worries about receiving a finished printout that nobody can correct or reuse next term.

Claude's output in the Claude Academy course materials example addresses that worry. Asked to convert a professor's handwritten integration notes into a LaTeX document and then a PDF, Claude delivered two files. The first, `calculus-integration-chapter.tex`, was the LaTeX source code, with packages configured for colored boxes, professional fonts and mathematical notation. It can be edited directly or used as a template for additional chapters. The second, `calculus-integration-chapter.pdf`, was the compiled 6-page result with all visual elements rendered. To aim for the same pair, the coordinator uploads the notes and asks Claude for a LaTeX document that is then converted to PDF.